An attorney keeps his matter files in Box, and during setup he learns that Claude cannot reach them yet. He wants to know how to fix that and whether he is stuck until he does. The `/cold-start-interview` skill of the litigation-legal plugin, in the GitHub repository anthropics/claude-for-legal, tells Claude to explain how to connect any connector that shows as not connected, and its example phrasing happens to use Box.

In Claude Cowork, the path is Settings → Connectors → Add → Box → sign in. In Claude Code, he adds the Box MCP (the Model Context Protocol connector for Box) to his config, or does it via `/mcp`.

He is not blocked in the meantime. The example says that the plugin works without Box: he pastes documents instead of pulling them, and connecting Box makes document pulls automatic.